`current_value` and `desired_state` are both nullable on a Security posture control in Claude Platform's Compliance API, for separate reasons. `current_value` is `null` on a manual control or when no value was read. `desired_state` holds the recommended value and is `null` when none exists for the organization, as in this excerpt:

```json
{
  "id": "allowed_invite_domains",
  "status": "descriptive",
  "current_value": "example.com",
  "desired_state": null
}
```